**portal.anthropic.com/programs/platform-terms**

https://portal.anthropic.com/programs/platform-terms is the Verification Portal address where an organization on the Claude API reaches the **Platform Zero Data Retention terms**. An admin of the organization that creates your user profiles signs in there and selects the organization. The address isn't the starting point for a company that uses Amazon Bedrock, which begins in AWS. Early acceptance can give zero data retention (ZDR) to customers who aren't eligible, so read about separating eligible traffic beforehand.